Marisol, a freelance web developer, spends forty minutes on a tram every morning and wants to use that time to check on the coding work she left with Claude Code. Carrying an open laptop in a crowded car is not realistic.

The Claude app for iOS and Android fits, because it is a client for Claude Code sessions: it lets her start, monitor, and steer Claude Code tasks from her phone. From the app she can reach cloud sessions and projects, which live in the cloud, or a session running on her own machine through Remote Control, the feature that links the app to a local Claude Code session.

On days when she brings her iPad instead, she needs no separate download. An iPad uses the same iOS app as the iPhone.